**I'm planning our Claude Code rollout on Claude for Government. Our proxy depends on `proxyAuthHelper`. Can I add it to the managed settings and go ahead?**

Talk to your Anthropic representative first, before you deploy. `proxyAuthHelper` is one of six Claude Code settings that the organization's Claude for Government settings turn off after a user signs in, and it is turned off wherever it is set. Placing it in the device's managed settings or in a user's own settings doesn't keep it active past sign-in.

The other five are `apiKeyHelper`, `awsAuthRefresh`, `awsCredentialExport`, `gcpAuthRefresh`, and `otelHeadersHelper`. The Claude Code command-line tool is in early access in Claude for Government, and access for an agency is also requested through the Anthropic representative.